A genealogy site that reads old parish records with Claude buys access through Google Cloud, in the offering that Anthropic manages. Its developer wants Terraform to talk to that offering and is unsure how many settings it takes.

Three arguments in the `anthropic` provider block target Claude Models on Google Cloud (Anthropic managed): `platform = "google_cloud"`, `google_cloud_project` and `workspace_id`.

```hcl
provider "anthropic" {
  platform             = "google_cloud"
  google_cloud_project = var.google_cloud_project
  workspace_id         = var.workspace_id
}
```

The `organization_id` that the Claude API requires has no place here. The Anthropic Terraform provider refuses it on this platform, and it refuses `profile` too. It authenticates with Google Cloud credentials, not Claude API credentials. Fewer resources are available on this platform, and the Terraform provider docs say which. The provider is in beta, so breaking changes are expected.